A group may clearly need a Claude tool and still be unable to have it yet, because the rollout objective includes a constraint that can only be satisfied once a review has cleared. The Claude Enterprise admin handles this by delaying the grant for that group and adding it when the review is through, so the constraint is never broken in the meantime. Among the approaches to granting surfaces (the places where members use Claude), this one is called "phased in behind a review."